**Why sending `iss` is not mandatory for MCP authorization servers**

Some authorization servers do not put an issuer parameter in their authorization responses. For that reason, the Model Context Protocol (MCP) design accepted in SEP-2468 (2026-03-25) stops at recommending it to servers with a SHOULD, while placing a firm MUST on clients to check any `iss` value they receive. The server requirement might be tightened to a MUST by later SEPs or releases, so the current MCP specification and its changelog are the place to confirm the present level.